**Scoping an Agent Skill as a coherent unit**

Deciding what an Agent Skill should cover is like deciding what a function should do. The skill should encapsulate a coherent unit of work that composes well with other skills. For example, a skill for querying a database and formatting the results may be one coherent unit, whereas a skill that also covers database administration is probably trying to do too much.